Opening the Console and checking two things, the access that the organization has and the settings of the workspace, is the prescribed remedy for one Claude API failure. It applies when a call is refused as not allowed for the credential that sent it. Sending the identical request again is not the answer, because this error is not retryable. The failure in question is HTTP 403 Forbidden, reported with error type `permission_error`.